**When Claude calls a tool that I defined in my iOS app, where does that code execute? Someone told me it gets run on Anthropic's servers.**

That isn't the case for tools you write. With Claude for Foundation Models, the beta Swift package for Apple's Foundation Models framework on the OS 27 betas, client-side tools run on the device. The framework's `tools:` array works unchanged: conform your type to `Tool` and hand an instance to the session.

```swift
let session = LanguageModelSession(model: model, tools: [FindRestaurantsTool()])
```

When Claude calls `FindRestaurantsTool`, the Foundation Models framework runs it locally. The tools that do execute on Anthropic's infrastructure are the server tools (web search, web fetch and code execution), which are a separate feature configured on `ClaudeLanguageModel`.